**I'm looking at the SignWell plugin for Claude, and I believe it has tools for updating and deleting templates as well as creating them. Have I got that right?**

Yes. The SignWell Model Context Protocol (MCP) server, listed in the Claude marketplace on claude.com, includes `template_update` and `template_delete` next to `template_create`. The full template group has six tools:

- `template_create`
- `template_update`
- `template_get`
- `template_list`
- `template_delete`
- `template_create_document`

Two names look alike and are separate tools: `template_create` and `template_create_document`. The six template tools sit among 14 tools in total, with six document tools and two file tools making up the rest. The listing describes the server as orchestrating SignWell's e-signature workflows for documents and templates.